Mateo builds a local MCP server that runs over stdio and needs an API key. He saves the server entry in the MCP Inspector, opens `mcp.json`, and finds the key name with nothing after it:

```json
"env": { "API_KEY": "" }
```

Nothing was lost. When an entry is saved, the MCP Inspector leaves each `env` key in `mcp.json` with an empty value and sends the real value to its secret store, the separate place where it keeps credentials.

That store holds each stdio server's `env` values, the OAuth tokens the Inspector has acquired (access, refresh and IdP session tokens), each server's OAuth client secret, and the enterprise IdP client secret from Client Settings. HTTP `headers` are not among them: those stay in `mcp.json` exactly as written, even when they carry a credential.